Two kinds of video measurements reach a Zoom Video SDK for Web app as events. A change in the size of received video arrives as a `width`, a `height` and the type `'received'`, through `video-dimension-change`. A change in quality details arrives tied to a `userId`, with any of `width`, `height`, `fps` and a `VideoQuality` value in `quality`, all four optional, through `video-detailed-data-change`.

```typescript
client.on('video-dimension-change', (payload: {
  width: number;
  height: number;
  type: 'received';
}) => {});

client.on('video-detailed-data-change', (payload: {
  userId: number;
  width?: number;
  height?: number;
  fps?: number;
  quality?: VideoQuality;
}) => {});
```